**Q: Just added GleanMark to Claude. What can I ask it?**

GleanMark connects Claude to the live U.S. trademark record, and its marketplace listing gives six examples of questions it handles. You can ask Claude:

- whether a name is already taken in a category
- who owns a mark
- how often an owner opposes other applications
- why an application was refused
- how many applications were filed in a year
- who the top filers are in a class

The examples range from questions about one name, mark or application to counts and rankings across many filings. GleanMark draws on over 14 million USPTO filings plus Trademark Trial and Appeal Board proceedings and opinions, according to the listing.